**`@file://` and `@data://` in the `ant` CLI**

`@file://` and `@data://` are the two prefixes that force how Anthropic's `ant` CLI encodes a file loaded through an `@file` reference, which is a string beginning with `@` in a stdin body or structured flag value that gets replaced by the named file's contents. `@file://` makes `ant` insert the file as text. `@data://` makes it insert the file as base64. Neither prefix is needed for the default behavior, in which binary files are base64-encoded automatically.